**Q: Zoom App backend. Any way to tell who opened the app without OAuth?**

Read the `X-Zoom-App-Context` header. The Zoom plugin's Zoom Apps architecture guide calls this the header data access layer: it provides user identity and meeting context, and the credential it requires is the app's client secret. Zoom sends the HTTP header when it loads the app's frontend. The value is encrypted, so the backend decrypts it with `aes-256-gcm`, using a key derived from the client secret:

```javascript
const key = crypto.createHash('sha256')
  .update(clientSecret)
  .digest();
```

The decrypted context contains `uid` (Zoom user ID), `mid` (meeting ID, if in a meeting), `aud` (the app's client ID), `iss` (`marketplace.zoom.us`) and `ts` (timestamp).